Noor submitted her plugin to a marketplace and saw it marked "not assessed" rather than passed or failed. Her repository includes a git submodule, and she wanted to know what else could stop a review.

The scan-plugins action in anthropics/claude-plugins-community does not review a plugin that has any of these:

- a file that isn't text, other than zip archives of at most 4 KB, images, fonts and documents
- a submodule
- a Git LFS file or other git filter
- a symlink that doesn't lead straight to one of its own files
- names that differ only in case
- one file with too much text for a part (large plugins are split into parts of at most 1 MB)
- more than 40 parts, or over 5,000 files

Noor's submodule alone was enough to keep her plugin from being reviewed.